"Configuration," in the context of MCP tunnels in Claude Enterprise, covers two groups of options: proxy settings and chart values. These are what an operator sets for the tunnel stack, the software whose components include `tunnel-client` (the tunnel client), `setup` (the setup component) and `mcp-proxy` (the stack's proxy). The stack can be deployed on Kubernetes with Helm or on a Linux host with Docker Compose.